An IT administrator runs a Claude apps gateway for her company. After an update she notices a new field in the attribution block of Claude Code sessions behind the gateway, and she decides she would rather remove the block, including for staff who use Claude Desktop's Code tab.

Claude Code 2.1.299 added that field to the attribution block in sessions behind a Claude apps gateway. One setting removes the block:

```
CLAUDE_CODE_ATTRIBUTION_HEADER=0
```

It removes the whole block, not just the new field. The same release added support for turning off the attribution block in Claude Desktop's Code tab. For that case, she sets `CLAUDE_CODE_ATTRIBUTION_HEADER=0` in the `env` of the gateway's `code` policy.